The MCP Infrastructure Working Group, often shortened to Infrastructure WG, is one of the Working Groups of the Model Context Protocol (MCP) project. It builds and maintains the infrastructure and automation that the project shares. Its stated aim is to make routine administration self-service, so that MCP maintainers and contributors can carry out ordinary administrative tasks on their own.